**For a long project, do I actually need to tell Claude to work step by step and note where it is, or can I leave that unsaid?**

Say it explicitly. For state management in long-horizon tasks, ask Claude to keep track of its progress and to focus on incremental work. Incremental here means making steady advances on a few things at a time rather than attempting everything at once, which is how Claude's latest models stay oriented across extended sessions. Pair the instruction with places to record progress: freeform notes in a file such as `progress.txt`, structured status in JSON, and git for a log and restorable checkpoints.